**How to move between a Claude for Education account and an earlier Claude account**

These steps are for a university user who already had a Claude Free, Pro, or Team account under a university email address before the university enforced single sign-on (SSO) on its Claude for Education account.

**Condition.** The steps apply only if the university has added you to its SSO application. Users who are added keep access to their existing Free, Pro, or Team accounts when SSO is enforced, so they have both the Education account and the earlier one available.

**Steps.**

1. Look at the bottom left corner of Claude for the profile icon, which shows your initials.
2. Click the icon.
3. Toggle to the account you want, either the Education account or your previous account.
4. Use the same icon whenever you want to switch back.

For example, a lecturer who has a Pro account under her university address and has been added to the SSO application can work in the Education account, click her initials in the bottom left corner, and switch to the Pro account.

**If you have questions.** The Help Center article "FAQs on using Claude for Education at your university" is written for students, faculty, and other users, and Anthropic suggests that administrators share it to help people get started. Beyond that article, individual users can self-serve in the Claude Help Center at support.claude.com or raise the question through their university's support channels.